Applications that already mint their own Google access tokens can feed them straight to Claude Models on Google Cloud (Anthropic managed). The TypeScript `AnthropicGoogleCloud` client from `@anthropic-ai/google-cloud-sdk` calls the supplied function for each request and prefers it to `googleAuth`, `authClient` and Application Default Credentials. The option for this is `bearerTokenProvider`; `myTokenSource` below represents the application's existing token minter.

```ts
import { AnthropicGoogleCloud } from '@anthropic-ai/google-cloud-sdk';

const client = new AnthropicGoogleCloud({
  project: 'my-gcp-project',
  workspaceId: 'wrkspc_...',
  bearerTokenProvider: async () => myTokenSource.getAccessToken(),
});
```